**Worked example: checking saved log keys against published fingerprints in Python**

A file named `keys.json` holds a saved response from `GET /v1/compliance/transparency_log/keys`, the Compliance API endpoint that lists the keys for verifying signed checkpoints of the Access Transparency transparency log (beta). Before trusting those keys, compare them with a record that the serving path cannot change. Anthropic keeps that record outside the API, in the "Published key fingerprints" table of its documentation, which covers every checkpoint signing key.

A fingerprint is the SHA-256 of the key's DER `SubjectPublicKeyInfo`, and `public_key` holds those bytes in base64. This script uses only the Python standard library:

```python
import base64, hashlib, json

PUBLISHED = {
    "1dff5fe420d49743fe444a04fc17f818eea856699dec2ebbc24df15602c74a58": "ecdsa_p256_sha256",
    "acf4766bb0f726acbfadbd97c1234eaafdc2ff8442dbc7e56f4b8ac8528d336a": "ml_dsa_65",
}

with open("keys.json") as f:
    log_keys = json.load(f)["log_keys"]

for key in log_keys:
    digest = hashlib.sha256(base64.b64decode(key["public_key"])).hexdigest()
    listed = PUBLISHED.get(digest) == key["algorithm"]
    print(key["key_hash"], "listed" if listed else "NOT LISTED")
```

The first entry is the current ECDSA signing key, key hash `1dff5fe4`, in service since 2026-08-17. The second is the ML-DSA-65 key, key hash `acf4766b`, which signs alongside it from 2027-02-05.

When the script prints `NOT LISTED`, check the live table, because `PUBLISHED` is only a copy. A planned new key is announced in the table at least 30 days before its first checkpoint signature, and during a planned rotation `log_keys` shows it over that same period. Retired keys remain in the table with their service dates. If the table does not have the key, the key is not legitimate, regardless of what `GET /keys` returned.

A checkpoint that fails the signature check counts as a verification failure. Report it to your Anthropic account representative or to Anthropic support at https://support.claude.com.